**How do I stop Claude from messaging or even listing my other Claude Code sessions? Any side effects?**

Add permission deny rules for the two tools involved. Claude finds other sessions with `ListAgents` and writes to them with `SendMessage`, and denying a tool removes it:

```json
{
  "permissions": {
    "deny": ["SendMessage", "ListAgents"]
  }
}
```

There is one side effect to weigh. `SendMessage` is also the tool Claude uses to talk to subagents and to agent-team teammates, so denying it takes away that messaging too. These rules control sending and listing. Incoming messages have a separate control, which is setting `crossSessionInbound` to `refuse`.